**Agents and sessions: how the two objects relate in Claude Managed Agents**

An *agent* in Claude Managed Agents is a stored configuration, and a *session* is started against it. Three settings define the agent's behavior, and all three live on the agent object: `Model`, `System` (the system prompt) and `Tools`. The dependency runs in one direction. A session cannot be opened unless its agent already exists, which makes `client.Beta.Agents.New()` the required opening move in the Anthropic Go SDK.

The link between the two is the session's `agent` parameter, typed in Go as `anthropic.BetaSessionNewParamsAgentUnion`. Its simplest form is the agent's ID as a string:

```go
Agent: anthropic.BetaSessionNewParamsAgentUnion{OfString: anthropic.String(agent.ID)},
```

Agents are versioned, and a bare string has no place to name a version. When a session must run on one particular version, the typed variant replaces `OfString`. In this fragment, `version` is a variable holding the desired version number:

```go
Agent: anthropic.BetaSessionNewParamsAgentUnion{
    OfBetaManagedAgentsAgent: &anthropic.BetaManagedAgentsAgentParams{
        ID:      agent.ID,
        Version: anthropic.Int(version),
    },
},
```

The field name depends on the SDK release. In Go SDK 2.16.0 and earlier it carries a trailing "s": `OfBetaManagedAgentsAgents`.

A third form, `agent_with_overrides`, handles the case where one session needs a different model, system prompt or tool set than the agent defines. The override applies to that session alone. It is still a form of the `agent` parameter, so the rule that an agent is created before any session holds for it too.